**What can `--verify` exit with when checking a server's skills?**

*I'm gating CI on skill verification in the MCP Inspector CLI. Which failures should I handle? Also, why would a server with zero skills fail?*

Four exit codes are specific to skill verification:

- `7`: a skill violates SEP-2640, through a conformance, digest or size mismatch
- `8`: `--verify` couldn't check every skill within its read bounds
- `9`: with `--verify --require-digests`, a skill advertises no digests
- `13` (`skills_empty`): `skills/list --verify` had nothing to verify because the server returned an empty catalog

The empty catalog is non-zero on purpose, since reporting "verified" over no skills would be a false pass.

```bash
mcp-inspector --cli node build/index.js --method skills/list --verify --require-digests
```